Cargo features are how the Anthropic Rust SDK, published as the `anthropic` crate and currently in beta, exposes optional functionality. A Cargo feature is a named switch on a Rust dependency that includes extra parts of the library. Enabling one takes a single command, with the feature's name in place of the placeholder:

```bash
cargo add anthropic --features <feature>
```

Names that fit there include `admin`, `schemars`, `vertex` and `test-util`.